A URL source has two keys in the Claude API's vision example: `"type"`, set to `"url"`, and `"url"`, set to the address of an image hosted online. Neither `media_type` nor `data`, the keys that a base64 source uses, appears in it. The object is the `source` of an `image` content block. Amazon Bedrock and Claude Models on Google Cloud (Google managed) do not support it, because they accept only base64-encoded sources. In Python:

```python
image_block = {
    "type": "image",
    "source": {
        "type": "url",
        "url": "https://platform.claude.com/docs/images/vision-example.jpg",
    },
}
```